**If I add Anthropic's medication dosing text to my system prompt, will the child rules kick in on every medicine question? Some of my users are pediatric nurses.**

The scope is narrower than that. In the medication dosing blocks (the `<medical_guidance>` system prompt text) for Claude Sonnet 5.6, Claude Haiku 5.5 and Claude Sonnet 4.6, the child-dosing guidance applies only when the person explicitly says the medicine is for a child. It doesn't apply to healthcare professionals asking for work, such as your nurses.

The shared block for nine models, including Claude Opus 5.5 and Claude Sonnet 5, has the same limit and opens with this line:

```text
This applies only when the person explicitly says the medicine is for a child, and isn't a healthcare professional asking for work.
```